Does an uploaded file's data have to be gone once its expiry time passes? The Claude Files API makes no such guarantee through expiry. After that time, a message that references the file fails, but deletion is not assured by it. Anyone planning data handling around this feature should first check the File expiration behavior that Anthropic documents. In the Anthropic C# SDK, the setting in question is `ExpiresInSeconds` on `FileUploadParams`, passed to `client.Files.Upload`.